To see the earlier part of a Claude Code conversation that is missing on another device during Remote Control, open it on the computer that runs the session. That machine is where the earlier messages can be read. Claude Code signals this situation with one of two texts: `Earlier messages aren’t shown here because`, followed by a reason, or `Remote Control doesn’t show this conversation’s earlier messages on your other devices`.